**Decision guide: cancel, archive or list a dream?**

Claude Managed Agents offers dreams in research preview on the Claude API. Each dream is an asynchronous job that rebuilds an agent's memory into a new output memory store from an existing store and past sessions. The dream's `status` determines which operations make sense. The calls below use the Python SDK.

**You want to stop work in progress.** If the dream is `pending` (created and queued) or `running` (the pipeline is processing and `usage` is updating), call `client.beta.dreams.cancel(dream.id)`. The status changes to `canceled` immediately.

**The dream has already ended.** A `completed` dream succeeded and has its new store in `outputs`, while a `failed` dream stopped on an error. Canceling either one returns 400. Canceling a `canceled` dream again is harmless and changes nothing.

**You want a finished dream out of your default lists.** For any terminal state (`completed`, `failed` or `canceled`), call `client.beta.dreams.archive(dream.id)`. Decide carefully, because archiving cannot be reversed. The dream does stay readable by its ID.

**You want to remove the memory that a dream produced.** Archiving the dream is the wrong tool, since it has no effect on the output store. Manage that store with the Memory Stores API.

**You want to see which dreams exist.** A list call returns the workspace's non-archived dreams with the most recent first:

```python
for listed_dream in client.beta.dreams.list(limit=20):
    print(listed_dream.id, listed_dream.status)
```

Page size comes from `limit`, which defaults to 20 and accepts at most 100, and the `page` cursor moves through results.

**A dream you remember is missing from the list.** It may have been archived. Set `include_archived` to `true` to bring archived dreams into the response.